An engineering manager deciding how much to build on a reference implementation asks which parts have never been exercised. The candidate is openshell-policy, in Anthropic's claude-quickstarts repository, which holds Claude Managed Agents sandboxes to a signed network ceiling in two phases: Discover, where agents' needs are worked out in staging, and Run, where they are held to the agreed policy.

Its ARCHITECTURE.md names two areas. The Claude reviewer, which serves Discover, has not run end to end. Its sessions are archived right after the verdict, and a failed archive is ignored. Those sessions have no budget, and the reviewer agent is not pinned to a version.

The second area is the Run phase. Run has no demo, and admission's checks have not run against the API.